**Q: Once the JWT checks out, what should my verifier hand back to the MCP TypeScript SDK?**

Return an `AuthInfo` object, a type exported by `@modelcontextprotocol/server`. In the TypeScript authorization example for the Model Context Protocol (MCP), protocol version 2026-07-28, `verifyAccessToken(token)` fills it from `payload`, the claims that the `jose` library's `jwtVerify` has validated:

```typescript
return {
  token,
  clientId: String(payload.client_id ?? payload.azp ?? ""),
  scopes: typeof payload.scope === "string" ? payload.scope.split(" ") : [],
  expiresAt: payload.exp,
  resource: MCP_SERVER_URL,
  extra: { sub: payload.sub },
};
```

`clientId` comes from the `client_id` claim and falls back to `azp`. `scopes` is the `scope` claim split on spaces, and `expiresAt` is the `exp` claim. `resource` holds the MCP server's URL, and `extra` carries the `sub` claim.